A recipe-tagging script writes the full HTTP body of each Claude call to a log file so its author can inspect odd results. Since he installed version 1.x of the `anthropic` Python SDK, the log shows a method object where the JSON used to be. He assumed a synchronous script would be unaffected by the upgrade.

His script gets the body through `.with_raw_response`, which returns the HTTP response object. In 0.x, `.text` and `.content` were attributes on that object. In 1.x, reading the body is a method call on both clients, the sync one included, and one name changes as well:

```python
# 0.x
r.text
r.content

# 1.x sync client
r.text()
r.read()

# 1.x async client
await r.text()
await r.read()
```

Adding parentheses fixes `r.text`, while `r.content` has to be rewritten as `r.read()`.